**My understanding is that /pre-meeting only flags estate and tax issues and doesn't act on them. Correct?**

Correct. Legal advice is listed as out of scope for the /pre-meeting skill in Anthropic's Claude for Financial Advisors plugin. The skill can pull estate and tax status from the estate platform, Wealth.com, while assembling the prep doc for a client review. Any findings are flagged for the advisor to evaluate, along with the household's attorney or CPA where relevant. The skill takes no action on them.